**Should another container join the MCP tunnel's Docker network?**

An unrelated container should stay off the Docker network that Compose creates for a Claude Enterprise MCP tunnel. The same caution means leaving `docker-compose.yaml` without any `ports` entry and limiting the people who can start processes on the host. All three rules guard against one risk: access to your MCP servers is open to any process able to connect to the stack's proxy, because callers aren't authenticated by `mcp-proxy`.